The Oak National Academy connector for Claude, which gives access to Oak's free resources for England's national curriculum, includes four tools whose names start with `get-lessons-`. It also includes a keywords tool and three tools whose names end in `-graph`. The marketplace listing gives the eight names as follows.

```
get-lessons-assets
get-lessons-quiz
get-lessons-summary
get-lessons-transcript
get-keywords
get-keyword-graph
get-misconception-graph
get-prior-knowledge-graph
```